**Q: What if a document we upload during Claude for Manufacturing onboarding disagrees with what I tell it? And what if we have nothing to upload?**

When a plant document contradicts the user, the plugin's `onboarding` skill lets the user's answer win. It tells Claude to name the contradiction once, along with the file, so that a stale document gets found. For example, if an uploaded file shows an old shift pattern and you give the current one, yours is recorded and the file is named.

With no documents to hand, the skill skips Step 2, the bulk document drop, and asks the questions of every later step directly.